Every morning, six developers at a small game studio gather for a check-in that wanders between weekend stories and feature debates. Their producer wants to know what the meeting should accomplish and what each person should say.

The stakeholder-update skill in Anthropic's product-management plugin calls this meeting a stand-up or daily sync and states its purpose as "Surface blockers, coordinate work, maintain momentum." A blocker is whatever is stopping someone's work from moving. The format serves that purpose with three items, which each person shares in turn: what they accomplished since the last sync, what they are working on next, and what is blocking them. An artist at the studio might report finishing a character model, starting its animation next, and waiting on a decision about the art style.